**Is a token file the only way to get an Idira SWA identity into the Anthropic SDK?**

There is a second way: a token provider. This is a function you pass to the Anthropic SDK that fetches the JWT-SVID from the SWA Agent. A JWT-SVID is the short-lived token that Idira Secure Workload Access (SWA) issues to carry your workload's SPIFFE ID. With a provider, the token stays in memory, and spiffe-helper no longer writes it to a file. The SDK still exchanges it for an Anthropic access token through Workload Identity Federation.

Two conditions apply. You need a third-party SPIFFE library to talk to the SWA Agent, and this approach isn't available in every language. The Python version uses the `spiffe` package. Where a provider isn't available, use spiffe-helper and a file.